The `build-zoom-rest-api-app` skill in the partner-built Zoom plugin (anthropics/knowledge-work-plugins) lists official sample repositories by Zoom, hosted under github.com/zoom. Those for OAuth are `oauth-sample-app` (OAuth sample), `server-to-server-oauth-starter-api` (S2S OAuth starter), `user-level-oauth-starter` (User OAuth), `server-to-server-oauth-token` (S2S token) and `server-to-server-python-sample` (Python S2S). S2S stands for Server-to-Server OAuth.